**Meaning of `session.thread_status_idle` in a read loop**

The `session.thread_status_idle` event marks the moment a session thread completes its turn and goes idle in Claude Managed Agents (beta). A loop reading a thread stream, such as one previewing a subagent's text through event deltas, uses it as the exit condition. In the Python SDK, with `stream` opened by `client.beta.sessions.threads.events.stream`:

```python
for event in stream:
    match event.type:
        case "event_delta":
            print(event.delta.content.text, end="")
        case "session.thread_status_idle":
            break
```